**Q:** Hi! We recently moved a conversation flow onto message threads, and I'm wondering whether that changes anything about the backup models we list for refused requests. We never had trouble before.

**A:** It can. Those backup models belong to server-side fallback, the beta Claude Messages API feature that retries a refused request on the models in the `fallbacks` field. On a message thread, the API might skip a fallback model, so don't count on every listed model getting a turn.

Threads can also be in play where you didn't choose them: the SDK's beta tool runner uses a thread by default, so code built on it is exposed to the same skipping. To see what actually ran, read `usage.iterations`, where a `fallback_message` entry names a fallback model that ran.